Near-`xhigh` accuracy at `high` effort is reachable on Claude Sonnet 5.5 for multistep tasks answered through structured outputs (schema-matching JSON), at a modest cost in output tokens. The same technique helps at `medium` and `low` effort, though it adds more tokens there and doesn't match `high`. It requires adaptive thinking and works by getting the model to think ahead of answering more often. End the system prompt with:

```text
Think the problem through before you answer.
```